**How to work with one memory in the Memories (Amazon Bedrock) beta API**

Once a memory exists in a memory store, three operations in the Memories (Amazon Bedrock) beta API address it individually. Each needs two identifiers in the URL: `{memory_store_id}` for the store and `{memory_id}` for the memory. The path is the same in all three cases, so the task comes down to choosing the HTTP method.

1. To read the memory, call Retrieve a Memory with GET:

```
GET /anthropic/v1/memory_stores/{memory_store_id}/memories/{memory_id}
```

2. To change the memory, call Update a Memory. The method is POST:

```
POST /anthropic/v1/memory_stores/{memory_store_id}/memories/{memory_id}
```

3. To remove the memory, call Delete a Memory with DELETE:

```
DELETE /anthropic/v1/memory_stores/{memory_store_id}/memories/{memory_id}
```

Check that `{memory_id}` is present before sending the update. A POST to the shorter path, `/anthropic/v1/memory_stores/{memory_store_id}/memories`, is a different operation in this API, namely Create a Memory. Creation and update both use POST, and only the trailing `/{memory_id}` segment separates them.

A client that builds the single-memory URL once can reuse it for all three steps above, switching among GET, POST and DELETE as it reads, changes or removes the memory.